**Our test for model fallback asserts that the switch request shows no prefix mismatch, and it passes. Is that enough coverage?**

No, that test can pass on a harness that is breaking preserved thinking. A prefix break means the conversation before a `thinking` block changed after the block was produced. The Claude API looks for it only in blocks that the current model can read. On a downgrade from Claude Fable 5.1 to an older model that can't read its blocks, they are dropped as `model_binding_mismatch` first, and any edit made on that request goes unreported. The break shows up later, on the next Claude Fable 5.1 turn. Extend the test so that it scans and measures every turn of the mixed-model conversation, including the turns after the switch back.